`inferenceTokenWindowPeriod` is a configuration key for Claude Desktop's per-user token limit, available in Claude Desktop 20.24353.0 or later. Setting it to `monthly`, together with `inferenceTokenWindowHours` set to `720`, makes every user's token count start over on the first of each month at 00:00 UTC. Devices need to be updated before the keys are set. A Claude apps gateway that doesn't know `inferenceTokenWindowPeriod` doesn't start with that key in its configuration.